The use-case-triage skill in the ai-governance-legal plugin (anthropics/claude-for-legal) calls for a 1-page brief when a non-lawyer has not had an attorney review a pending NOT APPROVED result. Claude is to include the AI use case and its scope, the specific red line or registry entry that blocks it, what a narrower version that might clear the elevated governance tier could look like (if anything), what the business will likely ask the attorney for, and the three questions to ask the attorney before accepting the no.